**Q: One of our clinic cases settled, so a filing deadline is moot. In the legal-clinic plugin's `/deadlines` skill I just mark it complete, right? I assumed complete and close were interchangeable.**

A: They differ, and a settled case calls for close. In the `deadlines` skill of Anthropic's claude-for-legal legal-clinic plugin, `--complete [id]` marks a deadline done, and the skill has Claude confirm with the student that the work was actually filed or submitted. Nothing was filed on your moot deadline, so that mode doesn't fit. `--close [id]` closes a deadline without completing it, and it requires a rationale in the notes explaining why. The skill's own examples of deadlines to close are a case that settled, a motion that was withdrawn, and a client who dropped the matter.